**Q: I went looking for full-length atezolizumab chains in the Binder Gauntlet developability ranges and couldn't find them. They were left out on purpose, weren't they?**

A: Yes. The Binder Gauntlet back-tests left proteins that are not size-matched out of every reference range. That covers the full heavy and light chains of atezolizumab and durvalumab, which appear in the panel only as Fv (variable-region) constructs. It also covers the full 340-residue taldefgrobep alfa chain, half of which is an antibody constant region; only its adnectin domain is included. Obligate-oligomer subunits, such as designed nanoparticle components, were excluded too, and the page notes that their free surface is an assembly interface. A reviewer may still want these proteins as context.